**Q: A colleague told me a limited watch in Claude Code can never see CI checks or comments. We're on gitlab.com. True?**

Not quite. A limited watch is the follow-up work on a pull request that you get when your session doesn't receive `/ship`'s commit and push. On gitlab.com, bitbucket.org, and dev.azure.com, it can also read checks and new comments, provided that you have all of these:

* a token that you created on the host and saved in git
* a terminal session
* an HTTPS remote
* an open pull request when the watch starts

Two things rule it out: the HIPAA configuration being applied, or `CLAUDE_CODE_DISABLE_NONESSENTIAL_TRAFFIC` being set. Reading checks doesn't extend to CI logs or re-runs, which a limited watch doesn't support.